Once you've dealt with whatever made your Amazon S3 bucket fail, such as an AWS organization policy that blocked Anthropic, the Enterprise Frontier Safeguards (beta) storage test needs another run, and a continued failure should be reported to your Anthropic account team. How you launch it depends on whether you left the Claude Console dialog. If you did, use **Finish setup** in **Storage destinations** followed by **Test setup**. If you stayed, click **Test again**.